For investment in multilingual search engine optimization (SEO), Automations.app's Search Console Skills plugin includes a skill that prepares a country, language and page-locale opportunity matrix. The Claude marketplace listing names two things that the skill uses for this work, Search Console and approved business context. Among the plugin's skills, this one is called `sc-localization-rollout`.